**How NTM EPS is built**

NTM (Next Twelve Months) earnings per share is the sum of four quarterly consensus mean estimates. With the sample rows for ticker D, which show 0.88, 0.72, 0.91 and 1.05 for Q4 2025 through Q3 2026, the total is 3.56. Claude fetches the estimates for the company and every competitor by setting `period_type="quarterly"` and `num_periods_forward=4` on `get_consensus_estimates_from_identifiers`. The method is prescribed by `earnings-preview-single`, part of the S&P Global plugin in the anthropics/financial-services repository.